Content can reach Claude through the output of a tool, not just through a prompt. For that reason it matters that Claude Enterprise can hold a tool's response for inspection before returning it to the model, including responses from tools connected through MCP, skills and plugins. The organization's security server gives the same allow or deny verdict it gives for prompts. Anthropic's name for the feature, in beta from August 5, 2026, is inference hooks.